**Starting a Rust MCP server over standard input and output**

To run a Rust Model Context Protocol (MCP) server on the stdio transport, the entry point needs two awaited steps: start the service, then wait on it before returning `Ok(())`. Keep logging off stdout, since stray output there would corrupt the JSON-RPC traffic. With `rmcp`, as in the 2026-07-28 tutorial whose server struct is `Weather`, the function carries `#[tokio::main]` and the two steps are `serve(stdio())` and `service.waiting()`:

```rust
#[tokio::main]
async fn main() -> Result<()> {
    let service = Weather::new().serve(stdio()).await?;
    service.waiting().await?;
    Ok(())
}
```